# Incident review: an expired certificate copy on an added tunnel host

This illustrative review concerns a Claude Enterprise MCP tunnel served by two Docker Compose hosts.

## Background

Host A was the *first host*, the one set up first. It ran the setup component, which issued the tunnel's server certificate. Host B was an *added host*, so it used host A's server certificate and certificate authority (CA). Following the rules for added hosts, the team neither ran setup nor scheduled renewal on host B.

## What happened

When setup issues the certificate, only the first host renews it, about every 60 days. Host A renewed as expected. Nobody copied the new files to host B, whose copy eventually expired, and requests failed. The team's only expiry alert watched host A.

## Why the first fix didn't work

The on-call engineer put the new files in place on host B with `mv` and left the containers running. A running proxy doesn't see a file that `mv` or `install` replaced, so nothing changed until both containers were created again.

## A proposal that was rejected

One engineer suggested scheduling renewal on host B. Renewal must not be scheduled on an added host.

## Actions adopted

The team now alerts on the certificate expiry date of each host. After every renewal or new CA, they update added hosts one at a time:

1. Copy `data/tls.crt` and `data/tls.key` from the first host.
2. Give both files owner `65532` and mode `0600`, and delete any transfer copy.
3. Create both containers again so that the new files load.

A team that issues the server certificate itself follows a different routine and renews it on each host.